**Commands blocked after an update, with a comment in the settings file**

Marcus maintains a Claude Code settings file for his mobile team. Months ago he added an explanatory comment to it and left a trailing comma after the last entry. After updating, Claude Code started blocking commands that had been running without complaint.

A breaking change in Claude Code 2.1.359 (January 5, 2027) explains it. In settings files that contain a mistake, a comment or a trailing comma, the deny rules, ask rules and `sandbox` rules can now apply, and they can block commands.

To find the files affected, Marcus runs:

```
claude doctor
```

He then fixes each file that `claude doctor` lists, which in his case means removing the comment and the trailing comma.